Stateless HTTP, enabled with `stateless_http=True` on the Python `FastMCP` constructor, suits a Model Context Protocol (MCP) server in these situations:

- It needs horizontal scaling, meaning multiple instances behind load balancers.
- It doesn't need server-to-client communication.
- Its tools don't require AI model sampling.
- Connection overhead should be kept to a minimum.

```python
mcp = FastMCP(stateless_http=True)
```

The mode applies to the StreamableHTTP transport and removes sampling and server-to-client requests, among other features.